Data held in PostgreSQL, MySQL/HeatWave, SQL Server or Snowflake, in Azure ADLS Gen2 or AWS S3, behind a generic REST or custom JDBC connection, or in Excel counts as an external system in one Claude Code plugin's listing. Connector skills for every one of these belong to Oracle AI Data Platform Workbench Spark Connectors.